**Q: I'm planning a Linux bot that creates Zoom meetings on its own, joins them, streams the transcript and tracks lifecycle events. Which Zoom plugin skills does that involve?**

The Query Routing Playbook in the partner-built Zoom plugin, in Anthropic's knowledge-work-plugins repository, uses this scenario as its example route: "Build a Linux bot that joins meetings, auto-creates meetings, streams transcript, and tracks lifecycle events." Its recommended chain has six skills in this order: `zoom-general`, `zoom-oauth`, `zoom-rest-api`, `zoom-meeting-sdk`, `zoom-rtms` and `zoom-webhooks`. The playbook gives reasons for the last four. `zoom-rest-api` handles meeting provisioning, `zoom-meeting-sdk` handles runtime join and control, `zoom-rtms` carries the live transcript and media stream, and `zoom-webhooks` supplies lifecycle notifications.